**Q: `/claude-api hillclimb` says it found a cheaper config. How do I know that isn't luck?**

Two settings decide whether a search by the Claude API skill's `hillclimb` command in Claude Code can be trusted.

First, hold out an evaluation split that the search never reads. Adoption is judged on that split, which exposes changes fitting only the tasks the search saw. In Anthropic's tau2-bench retail tests on earlier models, this is what caught the prompt edits.

Second, run the baseline repeatedly before the first change. Identical runs of one starting configuration differed by several tasks in those measurements. The repeats give the adoption gate, the check that decides whether a change is kept, a noise bar to judge against.